Running pods can end up with a certificate their tunnel doesn't trust when you use your own certificate authority (CA) with the Claude Enterprise MCP tunnel stack on Argo CD. It can happen if the setup component runs after `tunnel.domain` or the CA's Secret has changed, since the component has no way to compare your CA or domain with the tunnel. To prevent such runs, finish the first sync, put `setup.skip: true` in your chart values, and sync once more.

```yaml
setup:
  skip: true
```